**The one-host limit on mounting a memory store**

A memory store's mount path under `/mnt/memory/` is fixed by the store's name, and in self-hosted Claude Managed Agents environments that sets a limit on concurrency. Two sessions can't mount the same store on one host simultaneously, since both need the identical path. Each session should get its own sandbox. The sandbox-per-session pattern, in which a poller on the host starts a fresh container for every claimed work item, meets this rule automatically.